Lena is reading a long build log captured in a Claude Code trace, and it stops mid-line. She can't tell whether the build died there or the log was cut short, nor which tool produced the record.

The record is the `tool.output` span event, which Claude Code's OpenTelemetry traces (beta) attach to the `claude_code.tool` span when `OTEL_LOG_TOOL_CONTENT=1` is set. Each of its attributes is truncated at the content limit, which is 60 KB by default. A cut attribute comes with two companions, `<attribute>_truncated` and `<attribute>_original_length`. For a Bash call, whose text lands in the `output` attribute, Lena looks for `output_truncated` and `output_original_length`; if they are present, the telemetry limit ended the text. To find the tool behind the event, she reads the `tool_name` attribute on the parent span.